A singular name, a plural name and a name ending in `_stats` form a pattern that repeats three times in one fundraising plugin's tool list. Supporters have `get_supporter`, `get_supporters` and `get_supporters_stats`. For recurring plans there are `get_recurring_plan`, `get_recurring_plans` and `get_recurring_plans_stats`, and for donations `get_donation`, `get_donations` and `get_donations_stats`. Two further tools, `get_company_info` and `get_campaign`, sit outside that pattern. All eleven belong to Fundraise Up for Organizations, listed in the Claude marketplace.